The red lines question in the ai-governance-legal cold-start interview (Anthropic's claude-for-legal repository) asks: "What's the use case that's an automatic no — the thing someone could propose and you'd stop them immediately without needing to think about it?" Its answer feeds the plugin's `/use-case-triage` skill. That skill checks proposed AI use cases against these red lines before doing anything else, and it flags anything on the list as an automatic stop.